**The `id` path parameter of Update Slack Channel**

`id` is the path parameter of Update Slack Channel, the beta Claude API endpoint that changes a Slack channel's Claude Tag settings. It is a string holding the channel's identifier, and that identifier starts with `slch_`. The value replaces `{id}` in the route:

```
POST /v1/organizations/claude_tag/slack_channels/{id}
```